**Q: I assumed that running Claude requests in parallel means running the same prompt several times. Do the branches have to match?**

No. In a parallelization workflow, where a complex task is split into sub-tasks that run simultaneously and are aggregated at the end, the sub-tasks don't need to be identical, and that is the key insight of the pattern. Each sub-task can have a specialized prompt, different tools, or a unique approach tailored to its specific purpose. When evaluating materials for a part, for example, the metal request can carry criteria written for metal while the polymer request carries criteria written for polymers, even though both receive the same image.